**When my Claude Managed Agents session requests one of my custom tools, can I run it immediately and send back the output?**

Check permission first. The request arrives as an `agent.custom_tool_use` event, and you should read its `evaluated_permission` field before executing anything. A value of `ask` means the call has to be confirmed before you run the tool. A value of `deny` means you never run the tool, and you also never answer the call, so don't send a result for it. The second half of that rule is easy to miss if your handler replies to every request. In the Anthropic Java SDK (beta namespace), results go out as `BetaManagedAgentsUserCustomToolResultEventParams`, and that send belongs after the permission check.